Running a Bash command inside Claude Code's sandbox stopped being enough, by default, to skip the prompts in version 2.1.325. That release sends sandboxed commands through the normal permission flow. An administrator whose managed settings enable the sandbox, and who wants commands to continue without prompts, makes the change in the highest-ranking managed source. For administrators and individual users alike, the value that keeps commands unprompted is `sandbox.autoAllowBashIfSandboxed: true`.